Pre-registration, meaning manual registration of an OAuth client with each server, has two limitations according to SEP-991, the Model Context Protocol (MCP) proposal created 2025-07-07. If the client's developers do the registering, it is impractical, because servers may not exist yet when the client ships. If users do it, the experience is poor, because they have to manage credentials by hand. Both matter in MCP, where clients often connect to servers they have never encountered.